Whenever it seems handy, a moving company's quote-request agent on Claude Sonnet 5 switches from low to default effort, and a few turns later it registers another tool. Each step is followed by an expensive request.

Those steps invalidate the prompt cache, so the conversation gets written again. Anthropic priced this on August 24, 2026, with a triage agent on Claude Sonnet 5 and the 5-minute cache. Made mid-session at requests 12 and 17, the effort change and the added tool rewrote 39,000 and 60,000 cached tokens, for $0.23 USD per session in re-writes. Compaction, the summarizing of history at a token trigger, gives a better slot. Making both changes together on the first request after the first compaction cost $0.20 USD less per session, with a 95% confidence interval of $0.11 to $0.29 USD over five sessions per arm.